**`supportsAllDrives` and shared-drive parameters**

`supportsAllDrives=true` is one of four params that `files.list` in the Google Drive API v3 needs when working inside a shared drive:

```
driveId
corpora=drive
includeItemsFromAllDrives=true
supportsAllDrives=true
```

Per-file calls that accept it, namely get, update, copy, delete and download, should also carry `supportsAllDrives=true`. The exception is `files.export`, which does not take the parameter. This guidance comes from the google-drive-api skill in Anthropic's claude-tag-plugins repository.